**Can I pipe output inside a Claude Desktop `sshHostCommands` command?**

*My provisioning tool prints a lot, so I wanted to add `| jq` and an environment variable right in the `command` string.*

Move that logic into a script. The `command` field of an `sshHostCommands` entry, which Claude Desktop runs to create a remote machine, isn't the place for shell syntax such as pipes, variables, or quoted arguments. On macOS and Linux, write an executable script that begins with a shebang (`#!`) line and point `command` at its absolute path:

```json
"command": "/opt/acme/create-devbox.sh"
```

For Windows computers, put the same logic in a `.cmd` or `.bat` file. Desktop runs those files through `cmd.exe`.